The Model Context Protocol (MCP) was created at Anthropic by David Soria Parra and Justin Spahr-Summers. The idea originated with David Soria Parra, who was frustrated by constantly copying code between Claude Desktop and his integrated development environment (IDE). He recognized this as a classic M×N problem, meaning one in which multiple applications need multiple integrations, and he pitched Justin Spahr-Summers on building a protocol to solve it.